**Exposing a Python function to Claude as an MCP tool**

A developer who wants Claude to search for free meeting rooms writes that logic as a Python function with type hints and a docstring that says what it does. With version 2 of the MCP Python SDK, and a server created as `mcp = MCPServer("rooms")`, the opening of such a read-only tool is:

```python
@mcp.tool(annotations=ToolAnnotations(read_only_hint=True))
async def find_available_rooms(
    day: date, hour: int, people: int = 1
) -> dict[str, Any]:
    """Find rooms that are available for one hour and seat enough people."""
```

The function becomes a tool because of the first line, the `@mcp.tool()` decorator.